**Fitting a 12-minute job into four-minute calls**

Installing software on 12 tablets at about a minute each cannot fit in one call when the Claude app, on the web or desktop, allows a remote MCP server four minutes per tool call. The tool can instead handle a few tablets, return before time runs out, and state in its result how much remains. On the next call it passes over the tablets already done. Developers building for the Claude app use this design of several shorter tool calls, since progress updates alone aren't enough there.